Creativity and brand consistency matter in marketing and content creation, and Anthropic's case study describes one company looking past simple text generation to a model able to deliver complex cognitive tasks suited to those fields. That ability in Claude is the reason the case study gives for why Copy.ai, a go-to-market AI platform then running on the Claude 3 model family, selected Anthropic.